Everyone at a hiking-route planner has confirmed that nothing written during the failed upgrade matters, and the developer wants the spare database gone.

After a restore of self-hosted Claude Managed Agents, that spare is the `_upgraded` database, which holds what clients wrote between the backup and the restore. Dropping it cannot be undone, so the team's confirmation had to come first. The method depends on how the deployment runs.

On Kubernetes, connect to the `postgres` database as a database administrator and run this statement with the real database name in place of `<database>`:

```sql
DROP DATABASE <database>_upgraded;
```

On Docker Compose, run this command in the old Compose directory:

```bash
docker compose exec -T postgres sh -c 'psql -U "$POSTGRES_USER" -d postgres -c "DROP DATABASE ${POSTGRES_DB}_upgraded"'
```

In both cases the connection goes to `postgres`, and the name being dropped ends in `_upgraded`.